Amara is building a mobile research assistant whose users add whichever Model Context Protocol (MCP) servers they discover. She needs a way to register it with strangers today, and she hopes that later the phone's operating system could vouch for the app.

SEP-991, the MCP proposal created 2025-07-07, points her to OAuth Client ID Metadata Documents, in which the app's `client_id` is an HTTPS URL for a JSON metadata file. It describes them as a strict improvement over Dynamic Client Registration (just-in-time sign-up at a registration endpoint) for the most common open-ecosystem use case, which matches hers.

The proposal also says the mechanism can be extended in the future to better support OS-level attestations and `jwks_uri` values. That is room for growth and not something SEP-991 delivers, so Amara plans around the metadata file now and keeps a fallback for servers lacking support.